**Giving a Bedrock agent folders of skills**

Skills for a Claude Managed Agents agent on Amazon Bedrock can live in a folder inside the session's sandbox or in an S3 folder. The first location is declared with a `sandbox_path` entry and the second with an `s3_mount` entry. Whichever you use, enable the `read` tool on the session's agent, since both require it. An agent can have at most 20 such folders, listed in the `skills` array of the beta `POST /anthropic/v1/agents` body.